**Error format in the `build-mcp-server` deployment checklist**

The deployment checklist of the `build-mcp-server` skill, in Anthropic's `mcp-server-dev` plugin, has one item about how a remote streamable-HTTP MCP server reports failures. Its wording is: "Errors return structured MCP errors, not HTTP 500s with HTML bodies". A server meets the item when its failures come back in MCP's structured error form, and it misses the item when a failure produces an HTTP 500 response with an HTML body.